**I own my server's domain and want to prove that to the MCP Registry from CI. What does the login step look like?**

Use DNS authentication with the `mcp-publisher` CLI. In your GitHub Actions workflow, log in with the `dns` method, passing your domain and a private key read from the `MCP_PRIVATE_KEY` secret, then publish:

```yaml
- name: Authenticate to MCP Registry
  run: ./mcp-publisher login dns --domain example.com --private-key ${{ secrets.MCP_PRIVATE_KEY }}

- name: Publish server to MCP Registry
  run: ./mcp-publisher publish
```

`example.com` is only a placeholder, so swap in your own domain name before the first run. The secret holds your Ed25519 private key. Keep in mind that the MCP Registry is in preview, so breaking changes or data resets may happen before general availability.